Free-tier users of a business-plan generator get a fixed allowance per plan. The developer set an output cap, a time cap and a cap on tool calls, then wrote a loop that continues every pause. Some plans still ran well past the allowance.

The loop uses Resumable Messages, the beta Claude Platform feature that resumes a paused turn through additional requests. All three settings, `max_tokens`, `server_timeout_minutes` and a server tool's `max_uses`, limit only one request. None of them bounds the whole turn.

The turn-level cap belongs in the application's own loop:

1. Pick a limit for the turn.
2. After each request, add its `usage` to a running total.
3. When the total reaches the limit, stop resuming.

The API bills each request it serves, retries included, so count those too.